Write-only arguments on the Anthropic Terraform provider's `anthropic_telemetry_destination` resource, such as `headers_wo`, are never stored in Terraform state or shown in plan output. Setting one needs Terraform 1.11 or later. Terraform cannot see when a write-only value changes, so sending a new value also requires changing the argument's `_wo_version` companion, which for `headers_wo` is `headers_wo_version`.